**I uploaded a single skill, not a full plugin, to Claude for Government. I've edited it. Do I need to bump a version number somewhere?**

No, the version is handled for you. A skill added on its own becomes a plugin that takes the `name` from its `SKILL.md`. To update it, open the **Plugins** card under **Settings > Config**, click **Add plugins**, and upload the changed `.skill` file or a zip of the skill's folder, keeping the same `name` in `SKILL.md`.

The upload replaces the plugin that holds the skill and assigns a new version automatically. If you need to edit a `.skill` file first, unzip it, make your changes, and zip the folder that holds `SKILL.md`.